To collect Medicaid policy documents state by state, the fraud-detection skill in the `anthropics/healthcare` repository needs a record of where each state publishes them and which states are finished. A scraping loop takes the first row still marked `[ ]`, finds the index URL, scrapes policy-PDF links in Chrome, writes `<state>.json` and changes the mark to `[x]`. Every row from SC to DC already carries `[x]`, along with its URL, PDF count and access notes. That record is the checklist `state-policy/STATES.md`.